To let a travel group compare five places at a glance, a spreadsheet can set them side by side as columns, put a thumbnail photo above each, and run the details down the rows. Those rows cover logistics, ratings for experiences such as culture, food and nightlife, suitability for families and couples, a budget whose 7-day total is calculated automatically, one-line highlights, and clickable official tourism links. Claude produces this layout in the Claude app example of comparing travel destinations on Claude Academy.